**I'm new to this. My company already has accounts with AI providers, including one for Claude. Would we have to give those up to use Ramp Router?**

You can bring provider accounts with you. Ramp Router is an AI router powered by Claude, a service that lets a business reach leading AI models through one endpoint, and its Claude Marketplace listing says businesses can connect eligible accounts to Router through supported connections. Your Claude Platform organization is named specifically as one of the accounts that can be connected. Two conditions apply: the account has to be eligible, and it has to be connected through a connection that Ramp Router supports. The listing does not say that every provider account qualifies.